**Claude Platform on AWS → API keys in the AWS Console**

**Claude Platform on AWS → API keys** is the AWS Console location for managing API keys for Claude Platform on AWS. It is used because the Claude Console's own **API keys** page is not available for these organizations. Two more Claude Console pages are absent. **Members** does not apply, as AWS IAM manages access, and **Claude Code** is unavailable, so Claude Code usage is viewed on the **Usage** page.